**Disabling Research in Claude**

Research, the agentic multi-search feature in the Claude apps, is turned off through its indicator. While Research is on, a blue indicator sits at the bottom of the chat window, and clicking that indicator disables the feature. Turning it back on takes the usual route: the "+" button on the bottom left of the chat interface, followed by "Research." The feature is available on Pro, Max, Team, and Enterprise plans in Claude on the web, Claude Desktop, and Claude Mobile.